Progressive Disclosure Architecture is the name the Claude Skills Cookbook gives to the way Claude's Skills are loaded. Skills are organized packages of instructions, executable code and resources, and under this architecture a skill loads only when it is needed. The cookbook states that the benefit is optimized token usage. Progressive disclosure appears first in the cookbook's list of key features.